Searching in Canopy, the project management app specified for the AWS re:Invent 2025 long-horizon coding agent demo, uses one route, GET `/search`. The request carries a `query` shaped by `SearchQuerySchema` rather than a `body`, and the reply is shaped by `SearchResultSchema`:

```typescript
search: { method: 'GET', path: '/search', query: SearchQuerySchema, response: SearchResultSchema },
```

In the Canopy build plan, held in the archived anthropics/riv2025-long-horizon-coding-agent-demo repository, this route is the `search` entry of the `endpoints` object.